`sessionKey`, `sessionKeyV2` and `activitySessionId` are Anthropic's first-party authentication cookies. Each applies to anthropic.com, claude.ai and console.anthropic.com. Their lifespans differ: 1 month for `sessionKey`, 1 hour for `sessionKeyV2` and 12 hours for `activitySessionId`. All three belong to the necessary cookie category, which provides the basic functionality of Anthropic's Services and cannot be refused.